**Q: Staging started returning 403 the moment I changed the model string to `claude-opus-5-6`. We're on the Google managed Claude offering. Is the ID wrong?**

The ID is right: `claude-opus-5-6` is Claude Opus 5.6 on Claude Models on Google Cloud (Google managed). Look at the Google Cloud project instead. Calls to Claude Opus 5.6 need the project to meet one of two conditions:

- data sharing is turned on, or
- zero data retention is approved for Claude Opus 5.6.

A project with neither gets a 403 error back on requests to that model. Either condition is enough by itself, so you don't need both. Check which project your staging environment uses and whether it satisfies one of them. This is one possible cause of the 403, and it is worth ruling out first given what you changed.